The person signing a demand letter needs a quick way to see which citations to verify before it goes out, and origin tags on the citations supply it. For that reason the tags are never to be stripped or collapsed. Any tag containing `verify`, meaning `[web search — verify]` and `[model knowledge — verify]`, is first in line for checking because such citations have a higher fabrication risk than ones a research tool retrieved. Both points come from the `/demand-draft` skill in the litigation-legal plugin of Anthropic's claude-for-legal repository.